The direct verification request is a one-token call that you send to your organization's LLM gateway before opening Claude Code. It posts to the gateway's `/v1/messages` path with `max_tokens` set to 1, using `curl` in Bash or Zsh or `Invoke-RestMethod` in PowerShell. Because Claude Code isn't involved yet, a failure points at the gateway rather than your configuration. Both commands read `ANTHROPIC_BASE_URL` and the credential from shell variables, so export them in the shell even when the same values are already in a settings file.